Collecting a category of data that the privacy policy never mentions leaves a company two choices: revise the policy before launch, or stop gathering that data. Holding data past the retention period the policy promises is a second kind of mismatch. Both appear among the "common conflicts to catch" that Claude is instructed to look for during the privacy policy conflict check of `/privacy-legal:use-case-triage`, a skill in the privacy-legal plugin that Anthropic publishes in its claude-for-legal GitHub repository.